**Q: Since enabling Auto-connect on a managed MCP server, our identity provider's log shows failed sign-ins that nobody remembers attempting. When does Claude Desktop try, and how often does it retry?**

Those entries may be Claude Desktop's own attempts, because an identity provider's log can record a declined try as a failed sign-in. With **Auto-connect** (`oauth.autoConnect`) on, Claude Desktop 20.10192.0 or later tries the Windows-account sign-in at two moments: when the app starts, and when an access token expires and there is no refresh token. After a try fails, the app waits before the next one, for up to four hours. Meanwhile the user can sign in to the server with a click.